Existing software delivery cycles at enterprise clients weren't designed for having AI in the loop, so the way those clients build software needs redesigning. Justin Spratt held that "Once you do that strategy work, the adoption follows." He was describing, in a Q&A with Anthropic, how his firm Quantium, an AI and data analytics company headquartered in Australia, approaches rolling out Claude Code at enterprise scale.